**So my virtual camera finally works in the Zoom Video SDK on Windows, which is great, but it isn't keeping up with the frame rate it should have. What's likely going on?**

The Windows Send Raw Video example in the partner-built Zoom plugin (anthropics/knowledge-work-plugins) covers this under the common issue "Frame Rate Too Low." It attributes the problem to frame generation being slower than the frame rate, meaning your code needs more time to produce each frame than the target rate allows. The fix it gives is to optimize frame generation or to reduce the resolution. For reference, the example lists 90p, 180p, 360p, 720p and 1080p as the supported resolutions for injected video, with a frame rate of up to 30 fps.